Tomas starts a big refactor in the Code tab, hits his organization's token allowance mid-afternoon, and sets a phone alarm so that he can type "keep going" once the allowance renews.

Auto-continue makes the alarm unnecessary. Claude Desktop v20.10192.0 (2026-12-29) added it for third-party (3P) deployments: a Code session that the token limit stopped went on by itself when the limit reset, if that reset was within 24 hours. A reset further away than that did not qualify. Administrators who preferred an opt-in could set `autoContinueAtUsageLimit` to `false` in Claude Code's managed settings, which kept auto-continue off unless a user turned it on. If Tomas's administrator has done that, he needs to turn it on himself.